**The join effect in the Zoom plugin's React example**

The join effect is the `useEffect` that enters a Zoom Video SDK session in the Zoom plugin's React example (anthropics/knowledge-work-plugins). It begins with a guard that returns early when there is no client or when the component has already joined. Otherwise it awaits `client.join(topic, signature, userName)`, keeps the result of `client.getMediaStream()` in state, and sets `isJoined` to true.

```typescript
useEffect(() => {
  if (!client || isJoined) return;
  
  const join = async () => {
    await client.join(topic, signature, userName);
    const mediaStream = client.getMediaStream();
    setStream(mediaStream);
    setIsJoined(true);
  };
  join();
}, [client, topic, signature, userName, isJoined]);
```